stdio is the MCP transport that communicates over the standard input/output streams. According to the best practices reference in the mcp-builder skill of Anthropic's anthropics/skills repository, it is best for local integrations and command-line tools, and it also fits desktop application integration and single-user, single-session scenarios. Setup is simple, no network configuration is needed, and the server runs as a subprocess of the client. One warning is attached: stdio servers should not log to stdout and should use stderr for logging.